A developer at a small podcast studio has found Zoom's own example code for rearranging participants' video on screen. Before copying it into her app, she wants to know how old it is.

That example is `zoomapps-customlayout-js`, and the zoom-apps-sdk skill in the partner-built Zoom plugin for Claude marks it as stale. The skill gives that status to three official Zoom sample repositories:

- `zoomapps-customlayout-js` demonstrates the Layers API (immersive and camera mode rendering), was last updated Nov 2023 and uses SDK ^0.16.8.
- `zoomapps-texteditor-vuejs` demonstrates Collaborate mode (shared state across participants) with Vue and Y.js, was last updated Oct 2023 and uses SDK ^0.16.7.
- `zoomapps-serverless-vuejs` is a serverless sample with Firebase, was last updated Aug 2024 and uses SDK ^0.16.21.

All three predate `^0.16.26`, the version of the Zoom Apps SDK package `@zoom/appssdk` that the skill recommends for new projects.